Reconciling headcount in Claude Cowork draws on up to three connected tools. To pull active employees with their cost center, employment type, and start date, connect Gusto. To read what payroll posted to the general ledger for the period, broken out by cost center, connect NetSuite. To read the approved headcount plan kept in the FP&A planning folder, connect Google Drive, the only optional one of the three. Each tool gets its own connector, and you decide what permissions and access Claude has.